The linked cloud accounts feature of Claude Platform connects an AWS account, Google Cloud project, or Azure subscription that you've proved you administer to your Anthropic organization. It fits three situations:

- You use Claude through AWS, Google Cloud, or Microsoft Azure and want an Anthropic program to apply there.
- You begin using Claude in another account, project, or subscription that needs the same programs.
- You send user profile IDs from Amazon Bedrock or from Claude Models on Google Cloud (Google managed).